Once a large tool result or image has gone out in a Claude API request to a model running the preserved-thinking check (a comparison of the conversation as sent), shortening it in the application invalidates all thinking blocks that follow that turn. The fix comes earlier: cut the item to size before the first request that includes it. Afterwards, server-side context editing or compaction can do the clearing. The after-the-fact collapse into one-line extracts is client-side pruning, and the `preserved-thinking-migration` guide lists it with no workaround.